**Numeric IDs in the Confluence Cloud v2 API**

The Confluence Cloud v2 API, served under `/api/v2/`, identifies spaces, pages and comments by IDs that are numeric strings. This differs from v1, which used string space keys such as `ENG`. A v2 call needs the space's numeric ID, not its key. The endpoint reference of the confluence-api skill, in Anthropic's claude-tag-plugins repository, says the numeric ID can be looked up from the key with the query `?keys=ENG`.